Chasing overdue bills calls for messages that reflect how far past due each invoice is and anything the customer has replied so far. The Invoices & Payments for GoHighLevel plugin from MakeBox drafts one such reminder per late invoice, waits for the user's approval, and then has GoHighLevel deliver it as an SMS or an email. This work belongs to the skill called `remind-about-invoices`.